A bowling league secretary keeps two logins on the league's scheduling site. She opens the "connect my Claude account" form under one, switches to the other in a second tab, then submits the first tab. The server can't tell which account she meant.

For logged-in users, Sign in with Claude (beta) settles this with the account's ID. The developer puts the ID in the form. On submission, the server compares it with the account logged in to this browser's session and continues only if they match, so the secretary's stale form is refused.

On a match, the server stores the session's account ID alongside the values created for this sign-in: `state`, `nonce` and the code verifier. Once the account is linked, or an error has been shown, the server deletes all four so that nobody can reuse them.